**Q: I'm new to building agents for Claude Code plugins, and I never know what to put in my request. What should I figure out before asking Claude to generate one?**

Step 1 of the AI-Assisted Agent Generation Template in the plugin-dev plugin (anthropics/claude-plugins-official) gives four questions to think through first:

- What task should the agent handle?
- When should it be triggered?
- Should it be proactive or reactive?
- What are the key responsibilities?

The template's code review example shows a request that names a task, responsibilities and a trigger: "I need an agent that reviews code changes for quality issues, security vulnerabilities, and adherence to best practices. It should be called after code is written and provide specific feedback."